**Our support agent learns useful quirks about our product, then the next session has to rediscover them. What's the fix in Claude Managed Agents, and can the saved notes be tidied later?**

Give the agent a memory store. In Claude Managed Agents, that is a collection of text documents which the agent both reads and writes, so what it notes down in one session persists into later ones.

Tidying is handled by a feature called Dreams. A Dreams job takes two inputs, a memory store and the transcripts of past sessions, and from them writes a reorganized memory store. The output is a new store. Use the memory store for day-to-day persistence, and run a Dreams job when you want the accumulated notes reorganized.